**Q: How does `/scaffold-commerce-agent` check that what it generated actually runs?**

A: The verify step of this commerce-builder command (anthropics/commerce-agents) starts with the project's linter, plus its type checker when it has one. It then constructs the agent with the stub backend and this fake client from `commerce_common.testing`:

```python
FakeClient([text_message("hello")])
```

It sends one message and asserts that a `text_delta` event comes back. When the agent runs as a service, the message goes through the chat route and the session is loaded again. A transcript that holds the turn proves the session store. Given credentials for your platform, the command also runs one turn on the real client and shows the reply.